**A genealogy helper built on Mythos Preview**

Tracing a family tree takes hundreds of messages, so a genealogy assistant needs old discussion condensed while the user keeps typing. It runs on `claude-mythos-preview`, and the team is weighing a move from the Claude API to a cloud platform.

For background compaction, the beta (header `compact-2026-09-04`) that summarizes history in a parallel Messages API request, Claude Mythos Preview is listed on the Claude API and nowhere else. Relocating would mean switching models.

The Claude API list, by family:

- **Fable:** Claude Fable 5.2, 5.1 and 5
- **Mythos:** Claude Mythos 5.2, 5.1, 5 and Mythos Preview
- **Opus:** Claude Opus 5.6, 5.5, 5, 4.8, 4.7 and 4.6
- **Sonnet:** Claude Sonnet 5.6, 5.5, 5 and 4.6
- **Haiku:** Claude Haiku 5.5

Staying put, the team adds the header and `compaction={"type": "summarize"}` to the summary call.